**Q: Claude couldn't tell me what our team decided in yesterday's planning meeting. Would more thinking let it work that out?**

It wouldn't. Thinking on the Claude API is the reasoning Claude does before it answers, and it adds no facts that Claude lacks. If the meeting's outcome is something Claude was never given, deeper or longer thinking won't supply it. Missing information and insufficient reasoning are two different problems, and thinking addresses only the second. It helps most when an answer depends on steps, as in math, coding, analysis, and agent work. For the meeting question, Claude needs the notes themselves, for example included in your prompt.